Claude Cowork's broadest adoption at Jamf was not driven by engineers, which Jamf software engineer Nick Benyo called the biggest surprise in his Q&A with Anthropic. People across the organization used it for data blending, analysis and dashboard building, and he said bespoke dashboarding had been huge. Tasks that previously required a BI tool or an engineer's help were being done by the people themselves in minutes. According to Benyo, nobody had to teach them how to write a skill or explain what an MCP server is.